Aggregation mixups are errors in how per-case eval values get combined into one number, with mean versus sum as the typical example. They can yield spectacular phantom results that look exactly like a breakthrough until someone checks by hand. The `/claude-api hillclimb` workflow, which improves a Claude-powered app against a fixed eval, therefore treats a too-good-to-be-true number as a measurement bug until a manual cross-check says otherwise.